# How to back up your Claude memory on the legacy memory experience

These steps are for people whose Claude app still uses legacy memory. Two signs identify it: Memory is listed in Settings > Capabilities, or the updated Settings layout contains a setting named Generate memory from chat history.

**1. Bring up your memory.** You can do this in Settings or in a conversation.

For the Settings route in the updated layout, open Settings > Your Claude and select "Open" or "Manage" beside Claude's memory. If your app shows the older layout, open Settings > Capabilities instead and click "View and manage memory." Either path displays your saved memory, and neither includes Claude Duet's working notes.

For the chat route, send Claude this message:

```
Write out your memories of me verbatim, exactly as they appear in your memory.
```

**2. Copy the memory text.** Select the exported memory and copy it.

**3. Paste it into a local file.** Create a file on your computer, paste the text into it, and save it.

**4. Keep the file or take it elsewhere.** The saved text serves two purposes. It can stay on your computer as a backup of what Claude remembered about you, or you can bring it to another AI service when you want that service to have the same context.